While reviewing a pull request, Hannah notices that a colleague's group-lookup call carries a header with a date in it. She asks whether that line is mandatory and what value belongs there.

The call goes to the Claude API's Get RBAC Group endpoint, `GET /v1/organizations/rbac_groups/{rbac_group_id}`, which only Claude Enterprise organizations can use. The header in question is `anthropic-version`. This endpoint accepts it as a string and marks it as optional. Anthropic's example request for the endpoint does include it, with the value `2026-10-21`:

```bash
curl https://api.anthropic.com/v1/organizations/rbac_groups/$RBAC_GROUP_ID \
    -H 'anthropic-version: 2026-10-21' \
    -H "Authorization: Bearer $ANTHROPIC_API_KEY"
```

Hannah's answer to her own question is that the header is optional for this endpoint, and that keeping `anthropic-version: 2026-10-21` matches the documented example.